The sole lawyer at a growing private company has inherited several subsidiaries but no chart or list of them. She needs a starting record anyway.

When nothing is uploaded, the Entity Management module of the cold-start-interview skill (corporate-legal plugin, Anthropic's claude-for-legal repository) builds a starter entity table from her answers. It asks roughly how many active legal entities she manages and which jurisdictions matter. It asks who the registered agent is, whether she uses an entity management system or a spreadsheet, and how the cap table is kept.

The remaining questions cover who owns routine filings (annual reports, foreign qualifications, registered agent renewals), whether subsidiaries have their own governance cadence or are effectively dormant holding companies, and whether intercompany agreements exist, such as services agreements, IP licenses or loans. Answers go to `## Entity Management` in the config. An uploaded org chart, when available, is faster and more accurate.